A vault, in Claude Managed Agents, is what a session references to supply credentials for Model Context Protocol (MCP) servers. The servers themselves are declared on the agent, and each session provides the credentials through its vault reference. As a result, secrets are not part of the agent definition. MCP connector support in Managed Agents is in beta. The Messages API works differently: there, a request passes an OAuth access token as `authorization_token` in `mcp_servers`.